**Q: I'm new to the Claude Agent SDK. My app needs the agent's answer as JSON with proper types so my code can use it, and I'd still like to show live progress. Is there a feature for that?**

The feature you want is structured outputs, which gives you typed JSON responses from the agent. For live progress, enable partial message streaming, which yields incremental updates as text and tool calls are generated: set `include_partial_messages` (Python) or `includePartialMessages` (TypeScript) to true. Using both comes with one catch. The JSON that streams in, as a tool call's `input_json_delta` chunks, is unvalidated. Have your code wait for the final `ResultMessage` and read `structured_output`, which is the only place the validated result lands.